Eighty-six thousand dollars for one coaching staff's claude.ai project looks wrong, and it is. A sports league's developer copied a cost value into the budget tool as if it were dollars.

Cost rows from the Usage and Cost Analytics API give amounts as decimal strings in cents. This `cost` object, from a Claude Enterprise report grouped by project and project tag (beta, header `analytics-usage-cost-2026-08-24`), shows the format:

```json
"cost": {
  "currency": "USD",
  "amount": "86400.000000",
  "list_amount": "96000.000000",
  "requests": 3120
}
```

Here `amount` is $864.00 USD and `list_amount` is $960.00 USD. The fix is to parse the string and divide by 100. In Python, with `row` as one report row:

```python
from decimal import Decimal

dollars = Decimal(row.cost.amount) / 100
```